The Claude Java SDK and the Claude Ruby SDK raise an error if a structured outputs schema includes a map, dictionary, or record type. Such a type lists no keys, while structured outputs let Claude return only keys that the schema declares. The Python and TypeScript SDKs behave differently: they send the field as an object with empty `properties`.